A marketing operations analyst is writing an internal guide to the integrations her team uses with Claude. For the team's social media platform, Ordinal, she wants to record how many tools Claude gets and how their names are built.

The Ordinal connector's listing in the Claude marketplace shows 24 tools. Every name starts with the prefix `ordinal_`, followed by one of four verbs: create, get, list or manage. The remainder names the object, as in `ordinal_create_post` or `ordinal_manage_labels`.

For her guide she can note the count, the prefix and the four verbs, then add samples from the list such as these:

```
ordinal_get_workspace_context
ordinal_get_linkedin_profile
ordinal_list_subscribers
```